**My understanding is that the TRES matching skill pulls invoices and bills with no hints, so candidate matches always need a separate lookup. Is that right?**

That isn't right. In the TRES Finance plugin for Claude Code, the `tres-invoice-bill-matching` skill fetches ERP invoices with the `erpInvoices` query and ERP bills with the `erpBills` query, and both return results with match suggestions already embedded. A separate query does exist as well: `subTransactionToInvoiceMatchSuggestions` provides pre-computed suggestions that pair a sub-transaction with an invoice. A sub-transaction is the ledger record, identified by `subTxId`, that the skill links to an invoice or bill. All three are queries, so none of them changes any records.